An Enterprise member of Claude who opens an earlier Cowork task and finds it read-only should consider where the task ran. Tasks that ran on the member's own computer depend on an admin-controlled setting, and it has to be enabled for the member's role as well as for the organization. Turning it off for just one of the two is enough to make those tasks read-only in unified Claude. The setting to ask your admin about is **Cowork**.